**Instant retries make things worse**

Resending a request the moment it fails seems better than giving up, but in a Claude API eval it does more harm than leaving the error unretried. A loop with no delay multiplies spending without showing it, and it can escalate a lone 429 until the batch is torn down. The harness should instead pause between tries, randomize the pauses, and limit the number of tries. That combination is backoff with jitter plus an attempt cap.